**Filling PDF forms without losing their structure**

Two pieces of advice cover PDF form filling in "PDF Processing Advanced Reference", a file in the pdf skill of Anthropic's claude-agent-sdk-demos research agent. One concerns order of work: form fields should be validated in advance, before processing begins. The other concerns the choice of library. For keeping a form's structure intact, the reference rates one MIT-licensed JavaScript library above most alternatives, namely pdf-lib.